Halfway through a wrapper script that would sign each request by hand, a developer of a solar-installer quote assistant wonders whether reaching Claude through Amazon's cloud from the terminal really takes this much work.

The wrapper is unnecessary. On Claude Platform on AWS, Anthropic's `ant` CLI (1.42.0 or later, newer for `ant apply`) signs requests itself with SigV4, the AWS signature scheme. It uses whatever the AWS default credential chain finds: `AWS_PROFILE`, SSO, environment keys or a role.

```sh
export AWS_PROFILE="<aws-profile>"
export AWS_REGION="<region>"
export ANTHROPIC_AWS_WORKSPACE_ID="<workspace-id>"
ant models list
```

The alternative is an API key generated in the AWS Console, which goes in `ANTHROPIC_AWS_API_KEY` or is piped to `--aws-api-key-stdin`. With either method, `ant auth login` doesn't apply, and `ant auth status` confirms that AWS is the active credential, since others such as `ANTHROPIC_API_KEY` outrank it.